**An editor's corrections to an internal Claude Opus 5.6 announcement**

Below are four sentences from a draft email to engineering staff about Messages API services, each followed by the technical editor's reply.

> "We will pin the dated snapshot of Claude Opus 5.6 in production and use the alias in staging."

Only one ID exists on the Claude API. `claude-opus-5-6` is fixed, carries no date suffix and has no separate alias, so both environments send the same string.

> "Teams on Claude Opus 5.5 should expect a price change and must redo their thinking configuration."

Both halves are wrong. Claude Opus 5.6 is priced the same as Claude Opus 5.5, and settings for thinking and tool choice carry over unchanged.

> "So the Claude Opus 5.5 teams have nothing to verify."

They have two things to verify before switching. One is the data retention requirement that Claude Opus 5.6 has. The other is whether their code edits earlier turns of a conversation, because earlier turns must stay unchanged when thinking blocks are sent back to Claude Opus 5.6.

> "Our Claude Sonnet 5.5 assistant can keep its thinking settings, just like the Opus 5.5 services."

Check its thinking type first. Claude Opus 5.6 rejects `between_tools`, so a request that uses it needs `thinking` omitted or its type set to `"adaptive"`. Add three more points for that team: input and output prices are higher than on Claude Sonnet 5.5, the default effort is lower, and the data retention requirement applies. Those are among other changes, so point the team to the checklist for Claude Sonnet 5.5 as well.